**Support thread: porting an older integration to Claude Mythos 5.2**

**Developer:** We are verified for Claude Mythos 5.2 and are reusing a service built for an earlier Claude model. It runs on Amazon Bedrock (bedrock-runtime) and also submits batches through the Claude API. I set the model to `claude-mythos-5-2` everywhere, kept our `budget_tokens` setting, and kept the `output-300k-2026-03-24` header on batches. Is anything wrong?

**Support:** Three things need another look.

The first is the model ID. On Bedrock it is `global.anthropic.claude-mythos-5-2`. The short form `claude-mythos-5-2` is correct on the Claude API, on Microsoft Foundry, and on both the Google managed and Anthropic managed versions of Claude Models on Google Cloud. Bedrock is the single exception.

The second is `budget_tokens`. That setting is extended thinking, the manual mode of earlier models. Mythos 5.2 uses adaptive thinking, which is always on: the model chooses how much to think, and you steer it with the effort parameter. On the Claude API, effort defaults to `high` for this model.

The third is the header. `output-300k-2026-03-24` is a beta header for the Message Batches API that allows up to 300k output tokens. The models listed for it are Claude Opus 5.5, Opus 5, Sonnet 5.5, Sonnet 5, Haiku 5.5, Opus 4.8, Opus 4.7, Opus 4.6 and Sonnet 4.6. Mythos 5.2 is absent from that list.

**Developer:** What output size should we plan for, then?

**Support:** The published maximum for Mythos 5.2 is 128K tokens, which is the synchronous Messages API limit. Split longer deliverables across requests, or send the batches that need 300k to one of the listed models.